An analyst in a clinic's billing office has been asked to try Anthropic's healthcare tooling on sample notes this afternoon, and she needs to know what to type to get it set up.

The Claude for Healthcare plugin is installed with two commands, run in this order:

```
/plugin marketplace add anthropics/healthcare
/plugin install healthcare@healthcare
```

The first command adds `anthropics/healthcare`, Anthropic's GitHub repository, as a plugin marketplace. The second installs the plugin as `healthcare@healthcare`. Because Claude for Healthcare is one plugin, that single install brings the bundled skills, including `icd10-cm` for diagnosis coding, and each skill loads only when relevant. The plugin is experimental, meant for evaluation against test or sandbox systems, and not validated for clinical use.